**Q: We run two customized self-hosted Claude Managed Agents installs on 0.15.0: one on Kubernetes with the egress gateway, one on Docker Compose with our own files. Anything specific to those?**

Each has a change to make when you upgrade from 0.15.0 or earlier.

On the Kubernetes install, if `egress.mode: gateway` is set, the sandbox values file must name your server's Services. Skip that and `helm upgrade` fails.

On the Docker Compose install, the issue is paths. If you supply your own Compose files or mount files into the stack, update the earlier Compose paths. Otherwise the new stack doesn't find your files.

These two come on top of the other changes for your release, such as the rename from `cma-onprem` to `cma-server`.